**Asking for more than the basics**

Compare two prompts for the same job. One reads "Create an analytics dashboard" and stops. The other reads "Create an analytics dashboard. Include as many relevant features and interactions as possible. Go beyond the basics to create a fully-featured implementation." The second is the version to prefer when updating older prompts for current Claude models (Claude 4.6 and later, and Claude Haiku 4.5, among them), since language requesting extra quality and detail can make the result better. Those added sentences are called modifiers.